Each region that a platform uses with Enterprise Frontier Safeguards (EFS), in beta on Claude models on Google Cloud (Google managed), is described to Terraform by a `name`, a `location` and an `endpoint_group`. For US multi-region endpoints the entry reads:

```hcl
buckets = {
  us = {
    name           = "YOUR_BUCKET_US"
    location       = "us-west3"
    endpoint_group = "us"
  }
}
```

This map goes inside `module "anthropic_cms"` alongside `source = "./module/cms-setup"`, `project_id`, `contents = "records_transcripts_cases"` and `anthropic_org_id`, which you find in the Claude Console's organization settings. The file also declares `output "anthropic_enrollment" { value = module.anthropic_cms.enrollment }`. Save it next to the `module` folder as `main.tf`.